**Encrypted on the way, not signed in on arrival**

Traffic that reaches your private Model Context Protocol (MCP) server through an MCP tunnel is encrypted, yet the tunnel has not authenticated to the server on your behalf. In this Claude Platform research preview, upstream authentication is independent of the tunnel, and setting up OAuth on every server falls to your organization. A required bearer or OAuth token travels just as it would for a server with no tunnel: Messages API callers pass it through the MCP connector's `authorization_token`.